# Worked example: sizing up a 500-file migration in Claude Code

A developer on a Pro plan, running Claude Code v2.1.271, wants to migrate 500 files with a dynamic workflow, a script Claude writes to orchestrate many subagents. On Pro the feature has to be turned on first, from the Dynamic workflows row in `/config`.

She starts by running `/model`. Her habit is to switch to a smaller model for routine work, so she confirms the session's model before anything large begins. In the task description she also asks Claude to use a smaller model for the stages that don't need the strongest one.

Her first request covers a single directory, since a small slice gauges the spend before she commits to the full task. The workflow's `Running in background` line names `small` as the size in force. She never selected a size guideline, which is the number of agents Claude aims for, and `small` is the default for a Pro sign-in on v2.1.271 or later. Otherwise the default is `medium`. The `/config` row likewise marks the value as the default. Partway through she has seen enough and stops the run in `/workflows`, which is possible at any time and usually keeps completed work.

For the full migration she considers the advisory `Large workflow` warning. Under the built-in default its agent threshold stays at 25. If she picks `large` herself, that guideline's count of 50 replaces the 25. Were she to turn ultracode on, the warning would not appear, as ultracode already opts a session in to large runs.